**Last time I read about Skills, I came away thinking you had to upload the Word one before claude.ai could use it. Still the case?**

There is nothing to upload for that one. The Word Skill is one of Anthropic's pre-built Agent Skills for common document tasks, alongside PowerPoint, Excel and PDF. On claude.ai, the pre-built Skills are active when you create documents, and Claude uses them with no setup required.

Uploading belongs to the other kind. claude.ai supports both pre-built Skills and custom Skills, which are the ones you write yourself. Custom Skills are uploaded as zip files and are available on Pro, Max, Ultra, Team and Enterprise plans with code execution enabled.